**I'm new here and sketching an app where people photograph handwritten recipes. Can Claude handle the photos, and what else is on the menu?**

The feature you want is vision, which lets Claude read and analyze images that you send to it. Image input is supported by all current models: Claude Fable 5.2, Claude Opus 5.6, Claude Sonnet 5.6 and Claude Haiku 5.5. Their output is text.

Vision is one of many features on Claude Platform. Others include streaming, computer use, fast mode, prompt caching, thinking, web search and file handling. For a recipe app, structured outputs may also be useful, since it makes Claude's response follow a JSON schema that you provide, such as one with fields for ingredients and steps.